# Code review: matching the email-agent demo's handler patterns

A contributor submitted two TypeScript action handlers for a project modelled on the email-agent demo in Anthropic's `claude-agent-sdk-demos` repository (Actions Specification v2). A handler is the function that runs when a user clicks an action button; it receives `params` and a `context` object and returns a result.

**Submission 1, payment reminder:**

```typescript
await context.sendEmail({ to: acmeEmail, subject, body });
return { success: true, message: "Sent" };
```

*Comment A.* The return value is discarded. The demo's reminder handler stores it, notifies the user, and passes the message ID back in `data`.

*Comment B.* Nothing catches a failed send. The demo's example handlers guard email operations with try/catch, write an `"error"` log line and return `success: false` instead of throwing. A version with both fixes:

```typescript
try {
  const result = await context.sendEmail({ to: acmeEmail, subject, body });
  context.notify(`Payment reminder sent to ACME Corp for ${invoiceNumber}`, {
    type: "success",
    priority: "normal"
  });
  return {
    success: true,
    message: `Payment reminder sent to ACME Corp for ${invoiceNumber}`,
    data: { messageId: result.messageId, invoiceNumber }
  };
} catch (error) {
  context.log(`Failed to send payment reminder: ${error}`, "error");
  return {
    success: false,
    message: `Failed to send payment reminder: ${error.message}`
  };
}
```

**Submission 2, newsletter search:**

```typescript
const dateStr = cutoffDate.toISOString();
```

*Comment C.* This puts a full timestamp into the query. The demo's newsletter-archiving handler trims everything from the `T` onward and converts hyphens to slashes before building its Gmail query for the three newsletter senders:

```typescript
const dateStr = cutoffDate.toISOString().split('T')[0].replace(/-/g, '/');
const query = `(from:newsletter@techcrunch.com OR from:crew@morningbrew.com OR from:noreply@hackernewsletter.com) before:${dateStr}`;
const emails = await context.emailAPI.searchWithGmailQuery(query);
```

*Comment D.* Place the `searchWithGmailQuery` call inside a try block as well, so that a failed search is logged and returned as an unsuccessful result like a failed send.